Reviewing a design for an autonomous menu-costing assistant, a catering company's tech lead finds three questions tangled together: what the assistant is, where it works, and which job it is doing right now. Claude Managed Agents (beta) gives each question its own concept. The agent answers the first: it is the model, system prompt, tools, MCP servers and skills. The environment answers the second: it is the configuration for where sessions run, either an Anthropic-managed cloud sandbox or a self-hosted one. The session answers the third: it is a running agent instance within an environment, performing a specific task and generating outputs. In the revised design, the costing instructions and model choice go on the agent, the sandbox choice goes on the environment, and pricing Saturday's banquet is a session.